The `x-should-retry` header matters when a second Claude Plugins API upload also returns `registration_pending` (files stored, skills not fully registered). A value of `true` means that the server treats the failure as temporary: wait for `retry-after` and upload again, stopping at a limit of your own because each upload stores another version. A value of `false` means stop and contact support with the `request_id`. After stopping, an earlier version that worked can be served again by setting `served_version_id` to it. The server then registers its skills again, but the plugin becomes pinned, which cannot be undone.